**`isError` and `is_error` on custom tool results**

`isError: true` in TypeScript and `"is_error": True` in Python are flags that a Claude Agent SDK custom tool handler sets on the result it returns. The flag marks the result as a failed call rather than odd-looking data. A handler catches the error, writes its own message in the `content` array, and sets the flag, so Claude reads the developer's wording. That message can add context the raw exception lacks, such as which request failed or what to try instead.

```python
return {
    "content": [{"type": "text", "text": f"Failed to fetch data: {str(e)}"}],
    "is_error": True,
}
```